**`/tmp/tear-sheet/` in the S&P Global IB/M&A tear sheet**

`/tmp/tear-sheet/` is the directory where the investment banking / M&A reference of S&P Global's tear-sheet skill has Claude save query results. The instruction is to write the results immediately after each query. The files are:

```
/tmp/tear-sheet/company-profile.txt
/tmp/tear-sheet/financials.csv
/tmp/tear-sheet/segments.csv
/tmp/tear-sheet/valuation.csv
/tmp/tear-sheet/peer-comps.csv
/tmp/tear-sheet/ma-activity.csv
/tmp/tear-sheet/relationships.txt
```

Claude skips `segments.csv` if the query returns no segment data.